A backend engineer who already works with Claude Code has fallen behind on its recent changes. She has a short gap between meetings and wants one compact overview of the new features, the reasoning behind them, and the first steps for trying them.

The session "What's new in Claude Code" matches that need. Dickson Tsai of Anthropic presented it at Code w/ Claude 2026 San Francisco, Anthropic's developer conference, on May 6, 2026. It was scheduled from 10:30AM to 11:00AM in San Francisco, USA.

Anthropic described the talk as "A twenty-minute summary of what's new in Claude Code: what shipped, why we built it, and how to get started." Those three parts correspond to her three questions. To see it, she opens the session's page at https://claude.com/code-with-claude/session/sf-whats-new-in-claude-code and selects "Watch recording."